**Worked example: shortening the sub-processor notice period**

The `customize` skill of the privacy-legal plugin (GitHub repository anthropics/claude-for-legal) uses a change of sub-processor notice from 30 days to 14 days as one of its examples. The steps the skill lays out for Claude apply to it as follows.

1. **Load the profile.** After the user types `/privacy-legal:customize`, Claude is to read `~/.claude/plugins/config/claude-for-legal/privacy-legal/CLAUDE.md` and, one level above it, `company-profile.md`. A missing plugin config, or one still containing `[PLACEHOLDER]` values, means the user is told to run `/privacy-legal:cold-start-interview` first.
2. **Find the setting.** Sub-processor notice belongs to the DPA playbook, the team's positions for data processing agreements. The playbook also covers deletion, audit, liability, international transfers and standard contractual clauses (SCCs), and it records positions as processor and as controller. Escalation contacts sit elsewhere, in the People section, which lists the data protection officer (DPO), privacy team, engineering liaison, outside counsel and escalation chain.
3. **Show and ask.** Claude is to display the current value, 30 days, and ask for the new one, 14 days.
4. **Explain the effect.** The skill's sample wording is: "`/dpa-review` will now flag anything shorter than 14 days as a deviation. Existing DPAs stay as logged."
5. **Confirm and write.** The new value goes into the config after the user confirms.

The skill has Claude handle one change at a time and not re-ask the setup interview. A second example in the skill concerns data subject access requests (DSARs): once a new exemption is added to the playbook, `/dsar-response` surfaces it in the assessment step where the facts match.